**"This request came from another site and was blocked" in Claude apps gateway**

"This request came from another site and was blocked" is a browser message that a developer can see while signing in to Claude apps gateway. It means a cross-site form POST was stopped as protection against cross-site request forgery (CSRF). The block is expected when the sign-in page is embedded in another page or proxied. To get past it, the developer opens the verification link directly.